The telemetry destinations API on Claude Platform stopped requiring its beta header on December 16, 2026. The header in question is `telemetry-destinations-2026-08-11`. The requirement ended because OpenTelemetry export came out of beta that day, so requests to the telemetry destinations API could be sent without the header from then on.